**Two scans of one delivery slip, two different bills**

A bakery supplier's back-office app sends scanned delivery slips to the Claude API. One branch scans at a modest setting and another at the scanner's maximum. Both slips hold the same dozen lines, yet requests from the second branch bill noticeably more input tokens.

Vision inputs explain the gap. The Claude API tokenizes images and PDFs by pixel area, at roughly one token per 28×28 patch of pixels. Cost follows resolution and ignores how much information the page contains, so extra pixels are paid for even when they reveal nothing new.

For a rough estimate, multiply width by height and divide by 784 (28×28). A 1280×720 image comes out near 1,200 tokens. This is the current formula and should be checked against Anthropic's Vision documentation. The supplier's fix is to downscale every scan to the resolution that reading a slip requires.